Bills and usage data help Claude turn up more jobs worth doing in your project, and Claude can use connectors you have already set up as well. In Claude Code, both go to Claude through the cloud session that a `/big-bets` run creates. Wait for that session to start, open it, and attach the bills and usage data there. For a connector, send a message in the same session that mentions it by name. `/big-bets` ranks large jobs by what they could make or save; it is a public beta on some plans, and organizations with the HIPAA configuration don't have it.